**The `anthropic-beta` header on Claude Enterprise group requests**

`anthropic-beta: ce-user-management-2026-07-13` stopped being required on group and custom-role requests on August 19, 2026. On that date the Admin API user-management endpoints for Claude Enterprise (claude.ai) organizations left beta. Those endpoints cover members, invites, groups, and custom roles. A request that continued to send the header was accepted unchanged.

```
anthropic-beta: ce-user-management-2026-07-13
```